A company that reaches Claude through AWS and wants replies matching its own JSON schema has stable support on three platforms. Claude Platform on AWS is one of them, and the other two are Amazon Bedrock and Amazon Bedrock (bedrock-runtime). The capability to look for on any of these is named structured outputs, in which the schema is sent with the request and Claude's response follows it.